A Go developer who wants a lower-cost Claude model than the default, Claude Opus 5.6, should stay within the current generation when choosing it. Two ids meet that need in Anthropic Go SDK requests: `"claude-sonnet-5-6"` for Sonnet and `"claude-haiku-5-5"` for Haiku. Choosing Haiku, for instance, means setting this field in `anthropic.MessageNewParams`:

```go
Model: "claude-haiku-5-5",
```